**How a Zoom RTMS client learns the media URL and reports that it is ready**

Before any audio or video can arrive, a Zoom RTMS client has to find the media server. It obtains that address from the signaling handshake: the client opens with `msg_type` 1, and the server answers with `msg_type` 2, which includes the media URL. In the partner-built Zoom plugin's manual WebSocket example (anthropics/knowledge-work-plugins), these are `SIGNALING_HAND_SHAKE_REQ` and `SIGNALING_HAND_SHAKE_RESP`. Readiness for media is reported afterwards, also over signaling, with `msg_type` 7, named `CLIENT_READY_ACK`. On a successful response, the example reads the URL and connects:

```javascript
case 2:  // SIGNALING_HAND_SHAKE_RESP
  if (msg.status_code === 0) {
    const mediaUrl = msg.media_server.server_urls.all;
    connectToMedia(idValue, streamId, mediaUrl);
  }
  break;
```